An MCP tunnel on Claude Platform (research preview) can run without the `setup` binary that automates credentials, provided you do that work yourself. The Claude Console is where you obtain the tunnel token and where you register your CA. The CA and server certificate come from your own tooling, `openssl` being one option, and the token and certificate reach the proxy and cloudflared containers as secrets. This mode is named Manual, or the manual flow.